**How long to wait when a request gets no answer at all**

Arjun sends a large request from Claude Code over the direct Anthropic API, and nothing comes back. He wants to know how long the silence lasts before Claude Code gives up.

The timer involved is the first-byte deadline, which aborts a request when no response headers arrive after Claude Code sends it. For the first attempt, the default wait is:

- 180 seconds on the direct Anthropic API
- 300 seconds on Claude Platform on AWS or Amazon Bedrock

One second is added per 32KB of request body, so a 320KB body extends Arjun's wait to 190 seconds.

On Bedrock, the deadline is opt-in with `CLAUDE_ENABLE_BYTE_WATCHDOG_BEDROCK=1`. It doesn't run when `ANTHROPIC_BASE_URL` or `ANTHROPIC_AWS_BASE_URL` routes requests through a gateway. To choose another wait, Arjun sets `CLAUDE_STREAM_FIRST_BYTE_TIMEOUT_MS`.